**One word in place of "conversation" and "chat"**

Where the Claude Code panel in VS Code once said "conversation" or "chat", its menus, dialogs and notices now say "session". Someone looking for the old "New Conversation" command will find it under the name "New Session". This wording change is listed for version 2.1.334 in the changelog of Anthropic's anthropics/claude-code repository, among the VS Code changes.